The draft scoreboard for a ferry-timetable assistant has a line hard-coded in its template: "Best: v3, 82%". The developer wrote it by hand last week, and two more rounds have finished since.

In Claude's hillclimb workflow, where variants are tried in rounds and a builder produces `report.html`, an additional results page contains no typed-in numbers. The builder runs first. A script then computes every figure from the run's files:

- `results.jsonl`
- `errors.jsonl`
- `vN/change.*`, for each variant
- `_state.json`, which supplies the split and the best variant

The "best" marker therefore comes from `_state.json`, not from the developer's memory. The scoreboard also obeys the general rules for any custom page: one self-contained static file under a name other than `report.html`, a header saying what it is, every value escaped, and nothing loaded from the network.